The volunteer who maintains a chess club's tournament tracker needs an agent to edit pairing files, hunt through old result sheets and run a rating script. She had started writing her own wrappers for file access and shell commands.

Claude Managed Agents, Anthropic's hosted agent service, makes those wrappers unnecessary. Its prebuilt toolset, `agent_toolset_20260401`, holds eight tools: `bash`, `read`, `write`, `edit`, `glob`, `grep`, `web_fetch` and `web_search`. The shortest declaration in the agent config is this:

```yaml
{type: agent_toolset_20260401}
```

That bare form switches on all eight, and the two web tools are among them. Her tracker only touches local files, so she names both web tools and disables them:

```yaml
type: agent_toolset_20260401
configs: [{name: web_fetch, enabled: false}, {name: web_search, enabled: false}]
```

The remaining six tools cover the file and shell work.